**`claude_tag_category` and six other dimensions on AWS**

`claude_tag_category` is a dimension of the beta Usage and Cost Analytics API that is `null` on every row when the organization runs on Claude Platform on AWS. A dimension is a field by which results can be broken down. Six more behave identically on that platform: `claude_tag_user_id`, `user_profile_id`, and the four Claude Managed Agents dimensions, which are `agent_id`, `environment_id`, `deployment_id`, and `session_id`.